**Order by Cash App: food ordering inside a Claude conversation**

Order by Cash App is a plugin listed in the Claude marketplace on claude.com, at claude.com/marketplace/plugins/cash-app. Its tagline reads "Discover local food spots and order with a conversation," and its stated purpose is to bring local food ordering into Claude. The marketplace page carries an "Add to Claude" link.

According to the listing, the plugin covers four activities. A user can discover restaurants that are nearby, compare their menus, customize an order, and check out. The listing's phrase for where these steps happen is "all in the conversation," so the path from finding a local food spot to checkout stays within the chat with Claude.

One feature carries a condition. Order by Cash App has an interactive ordering view that opens right in chat, but it does so on clients that support it. A client here means the application through which a person is using Claude. The listing attaches this condition to the interactive view alone, so an accurate description of the plugin has two parts: discovery, menu comparison, customization and checkout take place in the conversation, and the interactive ordering view appears in the chat where the client supports it.